**I haven't built the agent yet. Should I create it first and add the approval rule afterward? Some of our sessions will also swap in their own tools.**

Put the rule in the create request. For a new agent in Claude Managed Agents on Amazon Bedrock (beta) whose tool calls need a person's approval, the request that creates the agent should carry `{"type": "always_ask"}` in the toolset's `default_config.permission_policy` and on each `configs` entry (the per-tool settings) that names another policy.

The sessions that swap in their own tools need attention too. A session's tool override replaces the agent's tools, so the agent's approval settings don't carry into it. Write the same `always_ask` settings into each override, both on the toolset's default and on any entry that names a different policy.